**Q: As far as I know, an agent conversation only runs in one line, so to try a different direction from the middle I have to start over and replay everything. Is that still true in the TypeScript Claude Agent SDK?**

No, conversations can be branched. Version 0.2.76 of the Claude Agent SDK for TypeScript added `forkSession(sessionId, opts?)`, a function for branching a conversation from a point. Its first argument is the ID of the session to branch, and the second argument, `opts`, is optional. If your project is pinned to a release older than 0.2.76, upgrade to get `forkSession()`.